**Q: Session delete refused because the worktree couldn't be removed. Any way to force it in Claude Code?**

Yes, since v2.1.268, which let you remove the directory anyway after git or a `WorktreeRemove` hook failed. Delete the background session a second time from agent view (`claude agents`, in research preview), or run:

```bash
claude rm <id> --force-remove-worktree <worktree-id>
```

In v2.1.268 this worked only when all of these held:

- The directory was a linked worktree under the repository's `.claude/worktrees/`.
- It had no uncommitted changes to tracked files.
- It contained no nested repository.
- No other session's record named it.

Before v2.1.268, a second delete was refused the same way. Later, v2.1.274 stopped a checked-out submodule from blocking the offer when Claude Code verifies it has no uncommitted changes to tracked files.